AskUserQuestion is the pop-up tool that the `modernize-preflight` command of the code-modernization plugin for Claude Code tells Claude to use for Check 0, its five questions to the human. The questions are never to be asked in chat text. The tool takes at most four questions per call, so questions 1–4 go in one call and question 5 in a second. Each question has its own options, one of them "Don't know", and the person can type an answer instead. While the pop-up is open, Claude runs the other checks, since none needs the answers.